**Partner driver or your own driver**

Picking up a partner's driver saves writing the code that controls the browser, while writing your own in Python or TypeScript is also supported. In both cases the SDK takes over the loop and applies the checks you have set up. This arrangement is the browser toolset class, currently in beta in Anthropic's Python and TypeScript SDKs, for the browser use tool that lets Claude navigate and interact with webpages.